**Cost and mechanics of the with-and-without-skill check**

In the fold step of Anthropic's single-agent-loop-kit, where a subagent becomes a skill and tools in the main agent, the with-and-without-skill check reruns a domain's tasks with the skill removed. The check is a paid run, so it is included when the size of the fold is first stated. It uses a switch that hides the skill, which means the check needs no code change. The kit's `templates/skill_loader.py`, a template for loading skills on demand, has such a switch.